**`AllowedCallers` and `InputExamples` in the Anthropic Go SDK: no beta needed**

`AllowedCallers` and `InputExamples` are ordinary fields on `anthropic.ToolParam`, the struct that defines a custom tool for the Claude API in Go. The first configures programmatic tool calling, and the second attaches example inputs to the tool. Neither one requires the beta namespace, and neither requires a beta header.

```go
&anthropic.ToolParam{
    Name:           "lookup_order",
    InputSchema:    anthropic.ToolInputSchemaParam{Properties: map[string]any{"order_id": map[string]any{"type": "string"}}, Required: []string{"order_id"}},
    AllowedCallers: []string{"code_execution_20260120"},
    InputExamples:  []map[string]any{{"order_id": "A-1001"}},
}
```